Live PR status, CI check results and unresolved review threads can be pulled into a project status page by way of the `gh` CLI. The same page can show pull requests arranged automatically in dependency order. Both features apply to PR-driven software projects, and both belong to Project Artifact, a plugin in the Claude plugin marketplace that publishes status pages as claude.ai artifacts.